An IT lead reviewing last season's onboarding tickets notices several new hires whose one-line Claude Code install ended in `Raw mode is not supported`. The cause was a dialog with nowhere to read input. Their organization's server-managed settings included changes that needed security approval, and Claude Code versions before 2.1.246 tried to show the approval dialog during `claude install`.

That dialog needs a terminal on stdin, the process's standard input. The new hires ran the installer from a pipe:

```bash
curl -fsSL https://claude.ai/install.sh | bash
```

In that form stdin was the pipe rather than a terminal, so the install failed. Version 2.1.246 and later skip the dialog during install, unless the organization's startup configuration waits for the settings fetch, as with `forceRemoteSettingsRefresh`. In that case a piped install still fails.